**Q: We want to add a regulator to what the Regulatory Legal plugin watches. I assume that means sitting through the entire cold-start interview again?**

No. The Regulatory Legal plugin for Claude has a `customize` skill for this case. It offers guided customization of your regulatory practice profile and lets you change one thing without re-running the whole cold-start interview, the setup step that builds your watchlist, indexes your policy library and learns your materiality threshold. Watched regulators are one of the settings that `customize` adjusts. Others include the policy library index and the materiality threshold, which is what the plugin's digest is filtered by.